**How do I change one thing on a Claude API user profile without resending everything?**

*I already have a user profile stored and only want to edit a single field. Do I have to send the whole record back?*

No. Call the Update User Profile endpoint, which is part of the beta Claude API reference:

```
POST /v1/user_profiles/{user_profile_id}
```

It changes the details of the profile and leaves every field you don't send as it was, so the body only needs what you want to change. A body containing just a new `name`, for example, replaces the name and keeps the stored access type, metadata and external user details. Note that the method is `POST`. A user profile is the record of an entity your platform serves through the API, such as an end-user.